Cardboard plays every edit in the chat, according to its listing in the Claude marketplace, and it lets the user undo any change. Cardboard is an AI video editor that builds an edit from a user's description and footage. A person who asks it for a cut, a title or a color grade can watch the result in the conversation and reverse the change afterward.